**Q: I'm nervous that /review-replies in the Windsor.ai plugin will start posting answers to our Google reviews on its own. Doesn't it publish automatically?**

It does not. The `/review-replies` command in the Windsor.ai for Organic Traffic plugin for Claude works in three steps. First it finds Google Business Profile reviews that have no owner reply. Then it drafts replies to them. Publishing comes last, and the command's description says it publishes them "after you approve", so a draft goes out only once you have given your approval.